**I swapped in our organization UUID in `customer-key-setup.md`. That's the only edit, so I can hit send now?**

Not yet: two of the three edits remain. `customer-key-setup.md` is the file that tells an Enterprise Frontier Safeguards (EFS) customer on Claude Platform how to create their own encryption key. After the organization UUID, you also need to:

- Replace every `<USER_PROFILE_ID>` with that customer's user profile ID, the ID of the profile that Anthropic approved when you onboarded them, such as `uprof_011CZkZCu8hGbp5mYRQgUmz9`.
- Add where the customer should send the key details once the key exists.

The organization ID and the user profile ID work as a pair. Together they tie the key to the customer's account with your company.